# Briefing: fixed settings and restrictions on an Anthropic Workspace

The documentation for the `anthropic_workspace` data source in the Anthropic Terraform provider describes several Workspace attributes that carry a restriction. Two of them cannot be changed once set, and two impose a rule on values or requests.

**The storage region is fixed at creation.** Inside the nested `data_residency` attribute, `workspace_geo` gives the geographic region for workspace data storage. It is immutable after creation, and "us" is its available value. The neighboring `default_inference_geo` answers a different question, namely which inference geo applies when a request omits the parameter, and it is either "global" or "us".

**The encryption key is fixed at attachment.** The `external_key_id` field, which identifies a customer-managed encryption key (CMEK) configuration, is write-once, so a key attached to a Workspace can be neither detached nor replaced. Key material can still be rotated: the organization rotates the underlying key on its cloud KMS, and the ID stays the same. On Claude Platform on AWS, the key is validated against the Workspace as it is attached, and a problem with the key policy is returned as an error on that request.

**A user profile applies to every inference request.** When a Workspace has a user profile, `user_profile_id` holds its ID, and each inference request through that Workspace must name the profile. The attribute is null when there is no profile.

**One tag prefix is not allowed.** The `tags` map holds user-defined string key-value pairs, and its keys may not start with `anthropic`.